**Claude refused a handful of requests in my batch. I expected the server to fall back automatically. What's the right move?**

Retry those requests yourself. Server-side fallback, which is set through the `fallbacks` parameter on Messages API requests, doesn't apply to the Message Batches API. The parameter isn't ignored either: a batched request that includes `fallbacks` returns a validation error, so adding it won't produce the behavior you expected. Keep `fallbacks` out of the requests that you batch. After processing has ended and you've retrieved the results, identify the refused requests and send them again.